What should a reviewer look for when a mid-sized update to the Claude library arrives? A developer on a language-exchange app wants a short checklist for her team, whose Python backend uses Claude to suggest conversation topics.

The Anthropic Python SDK's versioning policy provides the items. The package generally follows SemVer (semantic versioning) conventions, yet it may release three kinds of backward-incompatible change as minor versions, and each becomes a question:

- **Types:** Does the type checker still pass? A minor release may change static types alone, without breaking runtime behavior.
- **Internals:** Does the app touch parts of the library that are technically public but not intended or documented for external use? Those may change.
- **Rare usage:** Does the app use the SDK in an uncommon way? Changes not expected to impact the vast majority of users in practice may also ship.